**Account-identified traces in Claude for M365**

Three conditions govern a trace path that identifies the user's account in Claude for M365. The organization's settings must have loaded, they must name no custom OpenTelemetry collector, and Anthropic's records must show the organization is not HIPAA-regulated. Claude for Government is excluded from this path. When the conditions hold for someone signed in with a Claude account, the add-in can send a version of its traces with fewer fields, in requests carrying that person's account token. The destination is Anthropic's API at `api.anthropic.com`.